**Two version numbers and a date for self-hosted runners**

v2.1.317 and v2.1.345 are the Claude Code versions that matter to anyone whose self-hosted environment runs PR Steward. The first is the lowest release that runners may have before February 16, 2027, and the second becomes the floor starting that day. Ahead of the date, the runners should go through the steps that update them for auto mode. Regular upgrades with each new Claude Code release are the way to avoid falling under the minimum for PR Steward, the feature that pushes commits to pull requests for review feedback and failing checks.